A manual Claude API loop that overwrites its stored code execution container ID after every response can lose that ID, because some later responses include no container at all. The stored value should change only when a response supplies a new one, and otherwise remain as it was. What each following request sends as `container` is always the last `container.id` actually received.